Oluwaseun has just watched his agents produce hundreds of translated drafts for a point-of-sale system, and none of them has been built. As the developer responsible for the port, he wants to know when the errors finally get found and who runs the build.

The Claude Code Migration Kit gives the compiler its turn in Step 4. A single survey-build script runs it once per round, and the compiler's error list arrives as a machine queue. Until then the compiler is banned inside the translation loop, where Step 3's contract is "drafts don't need to compile" and where 64 agents running an expensive build independently would overload the machine.

The deny rules in `.claude/settings.json` stay active through Step 4 (prompt 05). Each round of that step gives Oluwaseun one survey build and its queue of errors.